**What details do I actually get about each organization when I list them with the Compliance API? I'm looking for an `id` field and can't find one.**

The identifier is called `uuid`. Every organization object that Anthropic's Compliance API returns from `GET /v1/compliance/organizations` has `created_at`, the creation time in RFC 3339 format; `name`, the organization's name; and `uuid`, its unique identifier in UUID format. A fourth field, `organization_type`, describes the kind of organization and is optional.

```json
{
  "created_at": "2025-03-12T18:22:41.123456+00:00",
  "name": "Acme Corp",
  "uuid": "a1b2c3d4-e5f6-4789-a012-3456789abcde",
  "organization_type": "claude_enterprise"
}
```